The Hostinger Connector plugin for Claude Code does more than deploy sites and apps. Through it, Claude can search for domains and register them, edit DNS records and snapshots, and check build logs. Claude can also manage Hostinger mailboxes, online stores, email marketing contacts, subscriptions and orders.